Nadia, a project coordinator, wants to check where Claude got each detail it put into her team's plugin, so she can spot anything out of date.

After customization, the cowork-plugin-customizer skill in Anthropic's knowledge-work-plugins repository has Claude give a summary of what was learned, grouped by source. The skill's example:

```markdown
## From searching Slack

- You use Asana for project management
- Sprint cycles are 2 weeks

## From searching documents

- Story points use T-shirt sizes

## From your answers

- Ticket statuses are: Backlog, In Progress, In Review, Done
```

The summary always includes MCP sections too, showing which MCPs were connected during setup and which ones the user should still connect, with instructions on how to connect them. Nadia can compare each line with what she knows.